**Q: With `prefix_mismatch_behavior` set to `"error"`, which mid-conversation edits return a 400 on the Claude API? I don't use compaction.**

Three edits did in Anthropic's November 2026 Messages API test on Claude Opus 5.5 and Claude Fable 5.2, in a conversation with no compaction:

- adding one tool to `tools`
- rewording the system prompt
- removing a text block from an earlier user turn

The error comes from the API's prefix checks on thinking blocks. The test used adaptive thinking, `high` effort, no caching, one defined tool, and `tool_choice` set to `none`, with one such conversation per model. The tool addition and the system prompt rewording also failed in a conversation that had been compacted.